**A long Claude Code session got compacted midway. In the Compliance API transcript I see two markers and part of the rewritten history is gone. What happened?**

Two rules combined. First, when a client rewrites or compacts its history mid-session, the local session transcript (Claude Enterprise, sessions on users' machines) inserts a marker message there and carries on with the new content the client sent.

Second, if your organization has a finite retention period and that new content includes assistant messages, the transcript withholds the new content up to and including its last assistant message. The second marker notes the withholding. What follows is only the user messages after that point, then the rest of the session. Both markers are endpoint-generated records with `provenance.type` of `synthetic_marker`.